**Missing data in report-builder: "n/a" with a reason**

The report-builder skill in Anthropic's Small Business plugin tells Claude how to handle a figure whose data is missing: mark it "n/a" and give the reason. Its example reads:

```
Labor — n/a (QuickBooks payroll accounts unavailable this run)
```

The skill also sets three prohibitions. Claude is never to estimate the figure, never to round toward a guess, and never to carry last period's figure forward silently.